**Claude Code remembered something wrong about my setup. Can I fix or remove it myself?**

Yes. The notes Claude writes for itself, called auto memory, are stored on your machine as plain markdown files, and you're free to edit or delete them whenever you like. From inside a Claude Code session, run `/memory` to browse the memory files and open one. If the command shows an option named **View memories**, pick it to look through saved memories or delete them. Locally, the files live in `~/.claude/projects/<project>/memory/` unless you've configured a different location.